**Finding a classifier other than Sonnet 5 in Claude Code**

If auto mode's action checks go to something other than Claude Sonnet 5, three known causes rank in a fixed order. An Anthropic-configured classifier model wins over the others, and the debug log names it. Next, a session running on Claude Sonnet 4.6 classifies with Sonnet 4.6. Last comes the model named in `ANTHROPIC_DEFAULT_SONNET_MODEL`, though Sonnet 5.5 or later and Opus 5.5 or later in that variable lead back to Sonnet 5. So a Sonnet 4.6 session with the variable set still uses Sonnet 4.6. The list isn't exhaustive.